**Q: In the Cookbook notebook for synthetic test cases, how is Claude shown what shape its generated values should take?**

A Python helper called `construct_variables_block(prompt_template)` builds that part of the prompt. In "Generate synthetic test data for your prompt template" (Claude Cookbook, August 16, 2024), it finds each `{{variable}}` placeholder in your template and writes one XML tag per variable, with bracketed placeholder text inside. For a variable named `animal`, it produces:

```
<animal>
[a full, complete, value for the variable "animal". (You do not need to repeat the variable name inside the tags.)]
</animal>
```

A second variable such as `topic` gets its own `<topic>...</topic>` block with the same wording and its own name. The notebook calls the combined output the variables block and uses it in the synthetic test data prompt.